A request such as "search for recent funding rounds in AI startups" asks Claude to search the web, while "build an agent to extract job listings from LinkedIn" asks for a reusable extractor. URL discovery on a site looks like "map all blog post URLs on example.com", and a scrape looks like "scrape the product listings from this URL". These plain-language prompts are the sample requests given for the Nimble plugin in its Claude marketplace listing.